**My Claude tool loop breaks occasionally. I rebuild history from blocks of type `thinking`, `text`, and `tool_use`. What am I missing?**

You are likely losing `redacted_thinking` blocks. If some of Claude's reasoning is redacted for safety, the Claude API can return this block type, which has encrypted data and no text. A filter that recognizes only `thinking` discards it silently, and the turn breaks as a result. Return a redacted block just as you would any other thinking block, most simply by sending the response's whole `content` unchanged.

Don't confuse it with the blank block that `display: "omitted"` produces. That one has type `thinking` with an empty string, while `redacted_thinking` is a separate block type.